**Covering domain-specific flaws in a security review**

Some vulnerabilities belong to a business domain: a refund process can be bypassed, currency conversion can be manipulated, and transactions can be replayed. A custom category lets a team add such business-logic checks to its security audit. These three appear together in the documentation of the Claude Code Security Reviewer GitHub Action, in the example category named "Payment Processing".

```
**Payment Processing:**
- Transaction replay vulnerabilities
- Currency conversion manipulation
- Refund process bypass
```